**Button CSS: where it goes**

Button CSS is the `<style>` block that styles the Claude button, the sign-in or Linked billing button used with Claude Platform OAuth (beta). Its place is the page's `<head>`. When the site's Content Security Policy (CSP) doesn't allow inline styles, the rules inside the block move into the site's own style sheet instead.

```html
<head>
  <style>
    .claude-button {
      display: inline-flex;
      align-items: center;
      /* remaining Button CSS declarations */
    }
    /* remaining Button CSS rules */
  </style>
</head>
```